**Q: I've used plenty of social analytics tools, so I always ask: does the vidIQ connector for Claude get its Instagram data from Meta's official API?**

No. vidIQ's Claude marketplace listing states: "Instagram data is not sourced through Meta's official API." The listing says that data for both Instagram and TikTok comes from a mix of third-party sources and vidIQ's own first-party collection. As for what Claude can do with those platforms, the vidIQ connector can discover public Instagram profiles and reels, and it can search Instagram and TikTok outlier content and creators. The discovery of profiles and reels is described for public Instagram ones.